**Describing a tool and its parameters in Java**

*I'm trying out the Claude Java SDK and want Claude to know what my tool does and what each argument means. Where do those descriptions go?*

They go in annotations on an input class. For the tool runner, the beta helper that runs tools when Claude calls them, each Java tool is a `BetaRunnableTool` made of two things: an input class and a function executed on each call. Put `@JsonClassDescription` on the class to describe the tool. Put `@JsonPropertyDescription` on each public field to describe that parameter. Then pair the class with its function:

```java
@JsonClassDescription("Get the current weather in a given location")
static class GetWeather {
    @JsonPropertyDescription("The city and state, e.g. San Francisco, CA")
    public String location;
}

BetaRunnableTool getWeather = BetaRunnableTool.of(
    GetWeather.class,
    input -> BetaToolResultBlockParam.Content.ofString("20°C, Sunny"));
```